**Getting a settings screen for a Claude Desktop extension**

Claude Desktop can produce a settings UI for a desktop extension on its own, so the developer declares the configuration instead of building the interface. This applies to extensions packaged as MCP Bundles, which are `.mcpb` files containing a local MCP server and a manifest. What triggers the automatic generation is a `user_config` section defined in the bundle's `manifest.json`.